Clouds and green hills showing up where product photos belong are a sign of unfilled image slots. When a brief supplies 1 photo and a carousel or product grid template needs 3, Canva fills the gaps with its stock landscape without any warning, and nothing looks wrong until the owner opens the design. The problem concerns social templates alone, since email rows never use Canva. Anthropic's canva-creator skill, in the small-business plugin, documents this failure in `gotchas.md`.